The usage field `usage.cache_read_input_tokens` in a Claude API response drops to zero when the prompt cache is missed. For a request made without cache diagnostics, that drop is all the evidence available. The number shows that nothing was read from the cache, but it gives no indication of what changed in the request. Cache diagnostics is the feature that adds the missing explanation by comparing the request with the previous one.